**Q: We run long generation jobs as batches and 128K output tokens is sometimes too little. A colleague says any recent Claude model can go higher. True?**

Only some can, and recency isn't the test. The extended output beta raises the output ceiling in batches to 300K tokens for these models:

- Claude Opus 5.5, Opus 5, Opus 4.8, Opus 4.7 and Opus 4.6
- Claude Sonnet 5.5, Sonnet 5 and Sonnet 4.6
- Claude Haiku 5.5

It is not available for Claude Mythos Preview, Opus 5.6 or Sonnet 5.6, which stay at 128K, or for Opus 4.5 and Haiku 4.5, which stay at 64K. For example, Claude Opus 5.5 can reach 300K in a batch with the beta, while Claude Opus 5.6 can't. The limit counts thinking and text together.